Extended thinking is always on for Claude Opus 5 in third-party (3P) deployments of Claude Desktop, as reported for version 1.24012.9 on 2026-07-24. What the user can adjust for that model is effort, with five levels available. The control sits in the model picker and was introduced in that release as the five-level effort selector.